A junior front-end developer got review comments twice last month about temporary logging lines left in his commits. He still needs those lines while troubleshooting with Claude Code, so he wants a reminder that doesn't get in the way.

The hookify plugin's README, in Anthropic's claude-plugins-official repository, includes an example rule named `warn-debug-code`:

```markdown
---
name: warn-debug-code
enabled: true
event: file
pattern: console\.log\(|debugger;|print\(
action: warn
---

🐛 **Debug code detected**

Remember to remove debugging statements before committing.
```

`event: file` makes it trigger on the Edit, Write and MultiEdit tools. The pattern matches `console.log(`, `debugger;` or `print(`. Since the action is `warn`, the rule warns but allows: Claude sees the reminder to remove debugging statements before committing and can still proceed with the edit.